Dele is wiring the "start call" button for a fitness coaching site and has to decide what lives in the browser, what lives on the server, and what must be known before a user connects.

For a Zoom Video SDK Web app, the preflight runbook in the Zoom plugin for Claude lists three required items:

- The Video SDK app credentials, meaning the SDK Key and Secret, are stored server-side.
- The session JWT token is generated by the backend.
- The session fields `sessionName`, `userName` and role type are resolved before join.

So Dele keeps the key and secret out of the front end, has his backend issue the token, and settles the three fields first. The same runbook links an immediate join failure to an invalid or expired token or a session field mismatch.